`source: { type: "file", file_id }` inside a `document` content block tells the Claude Messages API to take a PDF or text document from the Files API. In TypeScript, the block goes in the user message's `content` array next to a `text` block that holds the prompt. Below, `uploaded` is the result of an earlier `client.files.upload` call.

```typescript
const response = await client.messages.create({
  model: "claude-opus-5-6",
  max_tokens: 16000,
  messages: [
    {
      role: "user",
      content: [
        { type: "text", text: "Summarize the key findings in this report." },
        {
          type: "document",
          source: { type: "file", file_id: uploaded.id },
        },
      ],
    },
  ],
});
```